A nightly test suite for a board-game rules assistant starts a fresh agent session for every test case. The developer never wrote teardown code, figuring that each conversation disappears once the test ends.

Claude Managed Agents (beta) works otherwise. Sessions are stateful resources, and their transcripts persist until you delete them. The test suite needs a cleanup step that deletes what it creates, or the transcripts from every run remain.

A related point concerns zero data retention (ZDR). Managed Agents is not eligible for ZDR, with one exception: self-hosted Managed Agents under Legacy ZDR. Permission policies such as `always_ask` or `auto` address a separate matter, namely which tool calls can run.